While comparing runs of a refactoring task on Opus 5, a researcher named Ines notices that Claude Code sent effort `high`, although she had chosen a level above it. She is on the Anthropic API, and earlier she had put this in her settings:

```json
{
  "alwaysThinkingEnabled": false
}
```

That key turns extended thinking off, and it explains the change. Effort level controls how deeply the model reasons. Some models, Opus 5 among them, don't accept a level above `high` together with thinking turned off. On the Anthropic API, Claude Code sends `high` in place of the higher level to the models it knows reject that combination.

If Ines wants the higher level on Opus 5, she needs thinking on. She can remove the key, since thinking is on by default for models that support it.